A florist checks sales before the month is over, sets the total beside last month's final figure and concludes that business has fallen apart. The shortfall may only be the days that have not happened yet.

The output template for the report-builder skill in Anthropic's small-business plugin warns that a month-to-date figure compared against a full prior month always looks like a collapse. It tells Claude either to compare like-for-like or to label the comparison, as in this example, which sets month-to-date sales against the prior month's figure on the same day:

```
**Sales** — USD 21,400 month-to-date through Jul 27 (prior month same-day: USD 19,800, up 8%)
```

The rule is never to show a partial period against a full one without saying so. According to the template, that single mistake has sent owners into a panic over a number that was fine.